How does a developer reach a Claude Platform capability that has not yet joined the standard API? Experimental features and new model capabilities are made accessible ahead of that point through beta headers. On-demand compaction illustrates the pattern: asking Claude for a conversation summary at a moment of the application's choosing is still a Messages API beta on select models, so the request has to include the beta header `compact-2026-09-04`.